**Get Deployment (Claude Managed Agents, beta)**

Get Deployment is the Claude API endpoint that retrieves a single Managed Agents deployment. A deployment is a configured instance of an agent, bound to what it needs to run autonomously. The endpoint is part of the Managed Agents beta and uses the HTTP GET method, with the deployment's identifier as the last path segment:

```
GET /v1/deployments/{deployment_id}
```

Anthropic's example request for it sends the header `anthropic-beta: managed-agents-2026-04-01`.